The limit on a second wait is the worst acceptable value for a latency metric that a developer watches but is not currently shortening in a Claude API application. It applies when a candidate change improves the main metric and pushes the other one the wrong way. One case is a change that cuts the whole task's time while the first visible output arrives later. With no value stated by the developer, `/claude-api latency-optimize` assumes the second wait may be no worse than today.